**Reloading old conversations without a parser**

An old shopping conversation can be loaded without re-parsing if its carousels and itineraries were stored as tool calls, because tool calls live in the messages array in the model API's native format. Getting there takes three steps: the model makes a call with typed arguments, the server validates it, enriches it and emits an event, and the client draws the component. `present_itinerary`, `present_plan_comparison` and `present_products` are examples. Making each UI component a tool is the pattern recommended in Anthropic's "A guide to the anatomy of effective commerce agents."